Olu's assistant for field technicians looks up passages from equipment manuals and hands them to Claude with each question. To keep prompts short he includes only one passage, and answers often miss a step described elsewhere. His design is retrieval augmented generation (RAG), in which Claude draws on an organization's own documents to answer domain-specific questions. The evaluation in the Claude Cookbook guide "Retrieval augmented generation" (July 2, 2024) states the relevant relationship: a larger context window lets a model incorporate more retrieved information during RAG, which improves the quality of the generated output. Olu should consider context window size when deciding how many retrieved passages to include. He can test the change as the guide does, measuring retrieval performance and end-to-end accuracy independently.